**How to start an initiation report with the equity-research plugin**

This guide covers the `initiate` command in the equity-research vertical plugin of anthropics/financial-services, Anthropic's Claude for Financial Services repository on GitHub. A vertical plugin in that repository is a bundle of skills, slash commands and data connectors for one area of financial services, and the README says these plugins can be installed on their own.

1. **Choose the command by its purpose.** The `initiate` command carries the description "Create an initiating coverage report". To read its definition, open `plugins/vertical-plugins/equity-research/commands/initiate.md`.

2. **Decide whether to pass a ticker.** The argument hint is "[company ticker]". If you run the command with a ticker, Claude is instructed to use it as the subject of the report. If you leave the ticker out, Claude is instructed to ask you which company to initiate on, so be ready to name one.

3. **Expect a skill-driven workflow.** The command directs Claude to load a skill called `initiating-coverage` and begin its 5-task workflow. The stated aim of that workflow is to create an institutional-quality initiation report.

4. **Send the result for review.** According to the README, the agents in the repository draft analyst work product for a qualified professional to review, do not make investment recommendations, and stage every output for human sign-off. The README also makes you responsible for verifying outputs.

The two ways of invoking `initiate` compare as follows:

| How you run it | What Claude is told to do about the company | Skill loaded |
|---|---|---|
| With a company ticker | Use that ticker | `initiating-coverage` |
| Without a ticker | Ask which company to initiate on | `initiating-coverage` |